For a month, Raj's gateway rule has looked healthy. Staff at the public works department use Claude for Government normally, and outside accounts are refused. During a review, a colleague points out that the rule uses the "append" action for the `Anthropic-Allowed-Tenant-Ids` header, which carries the allowlist for tenant restrictions.

An append-only rule hides its flaw because ordinary traffic still works. The problem appears when a client supplies its own value for the header. That request can reach the server with both values, which either bypasses the restriction or makes that client's requests fail, depending on how the appliance merges the two.

The appliance must remove the incoming header before setting its own. Raj should switch from "append" or "add" to the distinct "set" or "overwrite" action found in most secure web gateway products, which removes and replaces the header in one step.